**Q: New to this. After moving to Claude Sonnet 5.6, does my response-parsing code need to change? Our chat UI also shows users what the model is doing between tool calls.**

Yes, two changes apply, and they apply no matter which model you are migrating from. First, your Messages API code must handle thinking blocks, the parts of a response that hold the model's thinking. Claude Sonnet 5.6 doesn't allow thinking to be disabled, so code that never dealt with these blocks before needs to deal with them now.

Second, set the thinking display. That step is conditional: it matters if you show thinking text or the text between tool calls. Your UI shows the text between tool calls, so it belongs on your list.